**My custom tool result got a 400 during a workflow run. Should I abort?**

*Python, Managed Agents. One rejected answer took down my whole loop.*

Log it and continue. In Claude Managed Agents (beta), a loop following dynamic workflow runs answers an `agent.custom_tool_use` whose `evaluated_permission` is `allow` when it arrives. The server can refuse an answer, for instance one sent after it archived the call's thread.

```python
match event.type:
    case "agent.custom_tool_use" if event.evaluated_permission == "allow":
        result = call_tool(event.name, event.input)
        try:
            client.beta.sessions.events.send(
                session.id,
                events=[{
                    "type": "user.custom_tool_result",
                    "custom_tool_use_id": event.id,
                    "content": [{"type": "text", "text": result}],
                }],
            )
        except anthropic.BadRequestError as error:
            print(f"Answer to {event.name} refused: {error.message}")
```

You write `call_tool()`, which runs the tool and returns its result as text. Other `evaluated_permission` values need separate handling.